The context window, the token space available to a request, can run out before the page limit of Claude's PDF support is reached. Dense PDFs cause this: files with many small-font pages, complex tables, or heavy graphics. Large PDFs may also fail short of the page limit, and referencing them through the Files API does not rule that out. The suggested fix is to split the document into sections. For large files, downsampling the embedded images can help too, since Claude processes every page as an image.